A single `SKILL.md` file is all that a basic Agent Skill starts with. It holds YAML frontmatter metadata, with `name` and `description` between `---` lines, followed by a markdown body of instructions. As the Skill grows, it can bundle additional files, referenced by relative path, that Claude loads only when needed. In this example, `./forms.md` refers to `pdf/forms.md`, next to `pdf/SKILL.md`.

```markdown
---
name: pdf-processing
description: Extracts text and tables from PDF files, fills forms, and merges documents. Use when working with PDF files or when the user mentions PDFs, forms, or document extraction.
---

If you need to fill out a PDF form, read ./forms.md and follow its instructions.
```